Tomás, a freelance developer, is adding live chat and a "call me back later" option for a dental clinic that uses Zoom Contact Center. The clinic's administrator asks which values to send him, and he needs to answer precisely.

According to the Contact Center runbook in the Zoom plugin (Anthropic's knowledge-work-plugins repository), the credential depends on the channel. Chat, video and ZVA channels need an `entryId`. Scheduled callback and campaign/web-tag scenarios need an `apiKey`. Since the clinic wants chat and scheduled callback, Tomás asks for both: the `entryId` for chat and the `apiKey` for callbacks.

If he later builds a Contact Center app that runs inside the Zoom client, the runbook adds another check: validate the app credentials and the OAuth setup in Marketplace. An invalid `entryId` or `apiKey` is one of the causes it lists when a channel's UI does not open.